**Q: Some of what I want from Claude in Slack is fuzzy, and I honestly can't say what "finished" would look like. Can I hand it over as a task anyway and let Claude decide when to stop?**

Ask it as a question instead. In Claude Tag (Claude in Slack), a thread closes through a verifiable end condition: an objective check passes, you approve a prepared result, or you choose between options. When a request has no such condition, no one can close the thread, neither Claude nor you. A request like "look at this" invites an open-ended report, and the thread stays open while you decide what to do with it.

So when you can't name a verifiable end state, reframe the request as a question rather than assigning it as a task.